**Q: Honestly, I can read a proposal myself. What would Claude take off my plate when I'm choosing between suppliers?**

The tedious cross-referencing. Comparing vendor proposals by hand means reading through multiple PDFs, keeping track of pricing structures that don't line up, noting what each vendor includes and what it sells as an add-on, and catching differences in contract terms that are buried in fine print. Claude does those jobs when you upload the proposals: it reads all of them, pulls out the details that you need for the decision, and puts them in a comparison spreadsheet. It identifies the pricing structures, highlights the meaningful differences and flags the terms that need your attention.